# Comparing three matplotlib patterns: line, bar and histogram

The `data-visualization` skill in the Data Analyst plugin of Anthropic's knowledge-work-plugins repository provides code patterns for a time-series line chart, a comparison bar chart and a distribution histogram. They differ in how they prepare data and annotate the result, and they share a finishing routine.

| | Line chart | Bar chart | Histogram |
|---|---|---|---|
| Data step | Loops over `df.groupby('category')` | `df.sort_values('metric', ascending=True)` for easy reading | Computes the mean and median of `df['value']` |
| Drawing call | `ax.plot` with `linewidth=2`, one line per group | `ax.barh`, giving horizontal bars | `ax.hist` with `bins=30`, `edgecolor='white'`, `alpha=0.8` |
| Annotation | `fig.autofmt_xdate()` formats x-axis dates | `ax.text` writes `f'{width:,.0f}'` just past each bar's end | `ax.axvline` draws dashed lines for mean (red) and median (green) |
| Legend | `ax.legend(loc='upper left', frameon=True)` | None | `ax.legend()`, showing both values |
| Output file | `trend_chart.png` | `bar_chart.png` | `histogram.png` |

**Where the numbers appear.** In the bar pattern, each value comes from `bar.get_width()` and sits directly beside its bar. The histogram places the mean and median values in legend labels instead, while the line chart's legend holds category names.

**What all three share.** Each pattern hides the top and right spines, the border lines of the plot area. Each then calls `plt.tight_layout()` and saves at dpi 150 with `bbox_inches='tight'`. The histogram's version reads:

```python
ax.spines['top'].set_visible(False)
ax.spines['right'].set_visible(False)

plt.tight_layout()
plt.savefig('histogram.png', dpi=150, bbox_inches='tight')
```